**Writing a resolver for Claude search result citations in Python**

An application that sends `search_result` blocks (its own citable text) to the Claude Messages API with citations enabled sometimes needs the original blocks behind a `search_result_location` citation. Three integers in the citation are enough to find them. The resolver below works on the request's `messages` and on a citation, both as plain dictionaries.

```python
def all_results(messages):
    found = []
    for message in messages:
        if isinstance(message["content"], str):
            continue
        for block in message["content"]:
            if block["type"] == "search_result":
                found.append(block)
            elif block["type"] == "tool_result" and isinstance(block["content"], list):
                found += [b for b in block["content"] if b["type"] == "search_result"]
    return found


def cited_blocks(messages, citation):
    result = all_results(messages)[citation["search_result_index"]]
    return result["content"][citation["start_block_index"]:citation["end_block_index"]]
```

`all_results` builds one running list. Numbering for `search_result_index` begins at 0 and follows order of appearance through every message and every tool result, so the count must not restart per turn. The second result found anywhere in the request is number 1.

`cited_blocks` then applies an ordinary slice with no offset. The start index is 0-based and included, the end index is excluded, and the selected blocks joined together are what `cited_text` contains.

Consider a result whose `content` has four blocks about a tent: poles, pegs, flysheet and storage. A start of 1 with an end of 2 returns the pegs block alone. A start of 1 with an end of 3 returns pegs and flysheet, and `cited_text` concatenates the full text of both.

No branch for an empty range is needed. `end_block_index` is always greater than `start_block_index`, so a citation covers at least one block.